Where a prompt came from can shape the results of a model comparison. If a support-ticket summarizer's instructions were revised again and again, they probably fit OpenAI in particular, and sending them unchanged to Claude through the OpenAI SDK compatibility layer carries that tuning along. Reworking them for Claude is worth considering, and the resource Anthropic provides for the job is its Prompting best practices guide.